Oksana maintains an internal support tool and wants agent conversations kept in her company's existing database. She would also like a page listing past conversations and a button to remove one, and she wonders how much she must build.

For the Claude Agent SDK, she writes a `SessionStore` adapter. Only two methods are required: `append`, which receives transcript entries, and `load`, which returns them for resume. Four optional methods add capabilities:

- `listSessions` makes `listSessions()` work against the store.
- `listSessionSummaries` gives one-call metadata reads.
- `delete` makes `deleteSession()` work; without it, deletion is a no-op.
- `listSubkeys` enables subagent resume; without it, only the main transcript is restored.

The Python methods are `list_sessions`, `list_session_summaries`, `delete`, and `list_subkeys`. Oksana's listing page calls for `listSessions` and her button calls for `delete`. Deleting a session's main key must also cascade to its subkeys and remove its summary entry.